**Scoping the work to adopt threshold compaction on the Claude API. How much logic lives in my client versus on Anthropic's side?**

Almost all of it is server-side. Once you enable this beta feature with the `compact_20260112` edit and the `compact-2026-01-12` header, the server handles four steps: it detects that input tokens have reached the trigger threshold, summarizes the conversation, creates a `compaction` block holding the summary, and continues the response with the compacted context.

Your client's step is to append the response to its messages for the next request. In Python:

```python
messages.append({"role": "assistant", "content": response.content})
```

On that next request, the API drops the content that comes before the `compaction` block, so you don't write token-detection, summarizing or trimming code.